Dele supervises the night shift at an internet provider's contact center. During an outage he has to open new cases, pull up existing ones, change them, look up the customer and check which incidents are active. He asks whether the plugin connecting Zendesk to Claude lists tools for those jobs.

Zendesk MCP Bridge, the Claude marketplace plugin for triaging, investigating, updating and reporting on Zendesk tickets, lists three ticket tools:

```
C_tickets_createTicket
C_tickets_getTicketById
C_tickets_updateTicket
```

It also lists one user tool and one incident tool:

```
C_users_getUserById
C_incidents_list_active_incidents
```

The names match Dele's five jobs: creating a ticket, getting a ticket by ID, updating a ticket, getting a user by ID and listing active incidents. The plugin works with his existing Zendesk account and permissions, and using it requires enrollment in the Zendesk Bridge Open EAP.